**My plan is to treat the key set endpoint as the list of trusted signers for our transparency log. Sound right?**

No. For the Access Transparency transparency log (beta), the authority is Anthropic's Published key fingerprints table. The verifier key set served by the Compliance API supplies key material, but the table decides which keys you trust and which are required.

Compute each served key's fingerprint yourself, as the SHA-256 of the base64-decoded `public_key`. In Python:

```python
import base64, hashlib

fingerprint = hashlib.sha256(base64.b64decode(public_key)).digest()
```

Keep a key only when both tests pass: you support its algorithm, and the fingerprint you computed appears in the table. Take each key's dates from the table as well.